**`user_define_outcome.max_iterations`**

`items.initial_events.user_define_outcome.max_iterations` is a read-only Number in the Anthropic Terraform provider's `anthropic_beta_deployments` data source. It counts the eval→revision cycles that run before giving up. The default is 3 and the maximum is 20. The attribute is part of `user_define_outcome`, which appears among the initial events sent to each session immediately after creation.

```text
items.initial_events.user_define_outcome.max_iterations  (Number)  default 3, max 20
```